A DevOps lead notices that developers keep changing how credentials are handled for Claude's shell commands, and she wants one fixed choice across the company.

In Claude Code's Bash sandboxing, the `credentials.preset` setting is locked against developer changes by setting it to `"standard"` in managed settings, the organization's deployed policy. This requires Claude Code v2.1.341 or later.

```json
{
  "sandbox": {
    "credentials": {
      "preset": "standard",
      "files": [
        { "path": "~/.aws/credentials", "mode": "deny" }
      ]
    }
  }
}
```

Two limits remain. Developers can still open a location that is hidden by default, for example with a `filesystem.allowRead` entry. Some Claude Desktop sessions also ignore the preset key, so she adds managed `deny` entries, like the one above, for the locations she wants hidden in those sessions.